**Q: Anthropic-held client credentials for my Claude connector. Possible if customers just paste in my server URL?**

No. An MCP server that a user or an organization Owner adds to Claude by URL is a custom connector, and custom connectors can't use Anthropic-held client credentials. That option is available to directory connectors, meaning MCP servers that Anthropic has reviewed and listed in its directory. If your design depends on Anthropic holding the client credentials, the server needs a directory listing.